Oleksandr's identity team configures everything from code. His task is to script the entries behind /v1/organizations/federation_issuers for their Claude Platform organization. He guessed the Python attribute name from the URL's last segment and could not find a matching method.

In the Anthropic Python SDK, federation issuers live at `client.organization.federation.issuers`, with `federation` and `issuers` as separate attributes even though the path joins them with an underscore. `create(**params)` sends POST /v1/organizations/federation_issuers. `retrieve(federation_issuer_id)` sends GET /v1/organizations/federation_issuers/{federation_issuer_id}, and `update(federation_issuer_id, **params)` sends POST to that same ID path. Each returns a `FederationIssuer`. To see what exists, `list(**params)` sends GET /v1/organizations/federation_issuers and returns `SyncPageCursor[FederationIssuer]`.

```python
# client is the SDK client; the params dicts hold request parameters
issuers = client.organization.federation.issuers
existing = issuers.list(**list_params)
issuer = issuers.create(**create_params)
issuer = issuers.retrieve(federation_issuer_id)
issuer = issuers.update(federation_issuer_id, **update_params)
```